# How to prepare Auto mode for February 16, 2027 (Claude Desktop on 3P with Amazon Bedrock)

Auto mode blocks actions that a safety check judges risky. Claude Code, which runs Claude Desktop's sessions, has a built-in check that covers for a model provider that doesn't review actions, and that check ends for all organizations on February 16, 2027, at 10 AM Pacific Time (18:00 UTC). Finish these steps before then.

1. **Test every selectable model.** Run the procedure called "Test Auto mode checks on one device" once per model that your users can select, beginning at the step **Start a Code session in Auto mode**.
2. **Ignore one setting.** Skip anything the procedure says about **Server-side Auto mode checks**. That setting does nothing with Amazon Bedrock.
3. **Read the diagnostic report.** A model passes when the report contains a `verdict` line and contains no `no_verdict` line. If the procedure's results table directs you to check a gateway, check the proxy that you set with a base URL key, if you use one.
4. **Update hosts, then devices.** Every device needs Claude Desktop 19.9903.1 or later, because Auto mode turns can fail on earlier versions once the built-in check ends. If you install Claude Code on SSH hosts yourself, update those hosts first.
5. **Fall back if a needed model isn't reviewed.** If the provider still doesn't review actions for a model your users need when the check ends, turn off **Allow Auto mode** (`autoModeEnabled`). Auto mode disappears from the Claude tab and the Code tab after each user quits and reopens Claude Desktop.